The install name of an additional Claude Enterprise MCP tunnel stack on Helm, such as `mcp-tunnel-3` beside an existing `mcp-tunnel`, is used for both the release and the namespace. The Secret that holds the certificates takes the same name. Do the work for the new install in a new directory, so that the existing install keeps its `values.yaml` and `rendered.yaml` files.